A client that asks Claude's Rate Limits API for ten entries at a time and reads only the first response can miss rate limit groups. When more entries exist than the `limit` value allows, the organization and workspace list endpoints hand back a cursor for continuing. The follow-up request carries that cursor in `page` and repeats the original filters unchanged, for example `group_type=model_group`. Repeat this in a loop to collect every entry. The response field that supplies the cursor each time is `next_page`.